A click that opens a new tab has a side effect, and the Claude API's browser use tool (`browser_toolset_20260801`) has a place to report it. If the tab is still open once the call finishes, your application adds a `tab_opened` entry whose `tab_id` also shows up in the `tabs` inventory. Download events are reported in the same place: the `state_changes` field of the `browser_state` content block. For calls without side effects, omit that field entirely, since the API rejects `"state_changes": []`.